While writing error handling for an admin tool, Ingrid treats every 400 as a malformed request and logs only the status number. A reviewer asks how she will tell one kind of 400 from another when looking up staff requests for a directory integration.

The Get Connector Request endpoint, `GET /v1/organizations/connector_requests/{directory_connector_id}`, can return the error `too_many_connector_requests` with HTTP status 400. That code is the value of `error.details.error_code` in the response body, so Ingrid's tool should read this field and log it next to the status. The same endpoint also returns a 400 when `organization_id` is neither a UUID nor an `org_`-prefixed ID, and it can return the Claude API's general HTTP errors like any other method.

The endpoint belongs to the Connectors API, which is in beta, available to Claude Enterprise organizations only, and requires the header `anthropic-beta: ce-connectors-2026-09-16`.